A member whose connection to Microsoft 365 in Claude is blocked by a device-based Conditional Access policy has to reconnect from a device that satisfies that policy. The error from Claude's Microsoft 365 connector shows which Microsoft Entra requirement applied. A managed-device requirement gives `AADSTS530003`, and a compliant-device requirement gives `AADSTS53000`. More detail on these cases is in the Microsoft 365 connector security guide.